After a franchise chain closed several branches, its operations analyst was left with phone numbers that nobody used, while new branches needed fresh ones. Each branch group sits in a Zoom sub account, and she needs to know what permission a cleanup tool should request.

Zoom's classic OAuth scope `phone:master`, "View and manage all sub accounts' Zoom Phone information", includes the number-management APIs. The Zoom plugin in Anthropic's knowledge-work-plugins repository lists them in its classic scopes reference. For the new branches there are Create phone numbers and Activate phone numbers. For the closed ones there are Unassign a phone number, Delete a phone number and Delete unassigned phone numbers. Get ported numbers details is also included. Peering numbers have their own calls under the same scope: List peering phone numbers, Update peering phone numbers and Remove peering phone numbers.